**Runbook: cutting off a compromised iOS or macOS app that uses App Attest**

**Scope.** These steps apply to apps that authenticate to the Claude API with App Attest, Apple's service for proving that an installation is a genuine, unmodified build. Confirm the method first. App Attest is one of four that Anthropic compares for Claude Platform, alongside API keys, Workload Identity Federation and CLI sign-in, and this procedure covers App Attest alone.

**Before revoking.** An app integration is the Claude Console record that registers your app and ties it to one workspace. Revoking it is permanent and affects every bundle ID it contains. Outstanding tokens are revoked, and devices can no longer request new ones.

**Revoke.**

1. Open the App integrations page in the Claude Console at `platform.claude.com/keys/app-integrations`.
2. Locate the integration. The list spans all workspaces in the organization; use the **Workspace** column or the **Workspace** filter to narrow it.
3. Open the **More actions** menu (three dots) at the end of the row, select **Revoke**, and confirm.

**Restore access.**

1. Create a new app integration. This requires your Apple Developer Team ID and the admin role in the Claude Console organization. Pick the workspace carefully: it cannot be changed afterward, and App Attest does not work where Anthropic Human Review is turned off.
2. Copy the new client ID (`clid_...`) from the **Overview** tab.
3. Update the app. On the Swift side, App Attest is configured in the Claude for Foundation Models package, so pass the new client ID to `.appAttest(clientID:)`. The package is in beta, needs the OS 27 betas, and its APIs might change during the beta.
4. Test on a physical device. The Simulator and hardware without a Secure Enclave cannot perform App Attest.